A farm equipment maker runs its diagnostics chatbot on Claude Platform on AWS. Its cloud engineer wants to read the records of Anthropic staff viewing chatbot content and needs to know which role and permissions to arrange.

These records are Access Transparency events, which can be read only while the Compliance API is on. On Claude Platform on AWS, the steps are:

1. Sign in to the Claude Console from the AWS Console with the Admin role.
2. Turn on the **Compliance API** toggle on the Compliance page at https://platform.claude.com/data-controls/compliance.
3. Read the Activity Feed, where the events are delivered.

The IAM policy must allow two actions: `UpdateComplianceSettings` for the toggle and `ListComplianceActivities` for the feed. The `AnthropicFullAccess` policy includes both. If the engineer uses a narrower policy, it needs each action for its corresponding step.